**Q: Where does CORS get configured for MCP servers and telemetry in the Claude Office add-in?**

On the service being called, in both cases. For `mcp_servers[].url`, CORS lives on the MCP server itself. The claude-for-msft-365-install bootstrap guide says public servers such as Linear and Atlassian already allow it, while internal ones almost certainly don't until you add it.

For `otlp_endpoint`, CORS lives on your OTEL collector's HTTP receiver. Most collectors default to same-origin only, so set `cors.allowed_origins` on the OTLP/HTTP receiver. These settings matter because the add-in makes its fetches browser-side from the Office taskpane, and the origin to allow is `https://pivot.claude.ai`.